`client.beta.messages.create` in the Anthropic Python SDK takes a `diagnostics` argument that enables cache diagnostics, which identifies where a prompt diverged from the previous request. The loop below begins with `prev_id = None`, checks two levels for `None` before reading the miss reason's `type`, appends the assistant content, and then updates `prev_id`.

```python
client = anthropic.Anthropic()

SYSTEM = "You are an AI assistant analyzing a large document. <document>...</document>"

messages = []
prev_id = None

for turn, user_message in enumerate(
    ["Summarize section 1.", "Now section 2.", "Now section 3."]
):
    messages.append({"role": "user", "content": user_message})

    response = client.beta.messages.create(
        model="claude-opus-5-6",
        max_tokens=1024,
        cache_control={"type": "ephemeral"},
        system=SYSTEM,
        messages=messages,
        diagnostics={"previous_message_id": prev_id},
    )

    if (
        response.diagnostics is not None
        and response.diagnostics.cache_miss_reason is not None
    ):
        print(
            f"Turn {turn + 1} cache_miss_reason: {response.diagnostics.cache_miss_reason.type}"
        )

    messages.append({"role": "assistant", "content": response.content})
    prev_id = response.id
```